The `nullable` keyword should be removed or replaced in schemas bound for Claude Sonnet 5.6. It is nonstandard, meaning it isn't part of JSON Schema. With structured outputs or strict tool use, Claude Sonnet 5.6 returns a 400 error for most keywords of that kind. Acceptance by Claude Sonnet 5.5 is no reason to keep one: the cleanup applies even to nonstandard keywords that the older model takes without complaint.